After a port from one cloud to another, a Claude request may start failing over an unknown `display` value in its `thinking` setting. If that value is `"updates"`, check whether the beta was carried over in the new platform's way of passing betas. All five platforms (the Claude API, Claude Platform on AWS, Bedrock, Vertex AI, Foundry) offer it in beta for Claude Fable 5, 5.1 and 5.2, Mythos 5.1 and 5.2, Opus 5.5 and 5.6, Sonnet 5.6, and Sonnet 5.5 with adaptive thinking. The required value is `thinking-display-updates-2026-08-18`.